For a Claude plugin's skills to produce output in your team's formats, Claude needs examples of finished work to learn the patterns from and write into those skills. A memo template, a brand guide, a successful redline, or last quarter's close package all serve, and these are called reference documents. They are one of three inputs to a plugin customize session. The others are the tools you use and a description of how the team works, covering terminology, the definition of done, and escalation rules that a new teammate would need.